**Troubleshooting thinking in streamed Claude API requests (Python SDK)**

*Symptom: the request fails with a 400 error after setting `thinking`.*

Check the model. Claude Opus 5.6, Claude Sonnet 5.6 and Claude Opus 5.5 take adaptive thinking and nothing else. A request that sets thinking to `disabled` is rejected with a 400, and so is one that supplies `budget_tokens`. The shape `thinking: {type: "enabled", budget_tokens: N}` belongs to older models. For Fable, Mythos 5/5.1/5.2, Opus 4.6 and later, and Sonnet 4.6 and later, use `thinking: {type: "adaptive"}`.

*Symptom: the stream shows no thinking text.*

The `display` field controls whether thinking text is returned. Its default is omitted on Fable 5/5.1/5.2, Mythos 5/5.1/5.2, Opus 4.7 and later, and Sonnet 5 and later, and the text is empty as a result. Ask for summaries explicitly:

```python
with client.messages.stream(
    model="claude-opus-5-6",
    max_tokens=64000,
    thinking={"type": "adaptive", "display": "summarized"},
    messages=[{"role": "user", "content": "Analyze this problem"}]
) as stream:
    for event in stream:
        if event.type == "content_block_delta":
            if event.delta.type == "thinking_delta":
                print(event.delta.thinking, end="", flush=True)
```

Confirm too that the handler reads the right field. Thinking content sits in `event.delta.thinking` on a `thinking_delta`, while `event.delta.text` belongs to a `text_delta`.

*Symptom: summaries are enabled, but they appear late.*

On Claude Opus 5.6 and Claude Sonnet 5.6 this is expected. Each summary is delivered only once its thinking block has finished.